Everything at a public library's catalog team deploys through Argo CD, including the stack that connects Claude to the lending system, so there is no Helm release to uninstall. For an MCP tunnel in Claude Enterprise managed by Argo CD, first switch off automated sync. Then run the Helm scale-and-wait commands, dropping `helm uninstall` and the `&&` in front of it:

```bash
kubectl -n mcp-tunnel scale deployment/mcp-tunnel --replicas=0
kubectl -n mcp-tunnel wait --for=delete pod --timeout=330s \
  -l app.kubernetes.io/instance=mcp-tunnel,app.kubernetes.io/component=gateway
```

When the pods have disappeared, delete the install's Application. A team that installed with `kubectl apply` (Kustomize included) runs the same two commands, then deletes from the cluster the resources listed in that install's manifests. If the wait times out, `kubectl -n mcp-tunnel get pods` shows whether a pod is stuck.